Midway through a long Claude Code session, a backend engineer named Kwame sees one of his plugin's automatic steps fail, and he gets ready to reinstall the plugin:

```text
Failed to run: Plugin directory does not exist: <path>
```

The failing step is a plugin hook, a command run on an event. This message appears when the directory that the session loaded the plugin's hooks from is gone from disk, and the hook doesn't run. Kwame's first move should be a reload at the Claude Code prompt, even if the message says to reinstall:

```text
/reload-plugins
```

The reload loads the plugin's hooks from the plugin's current directory. He then reads the reload's output to confirm the result, since the failure appears only once per session for each hook event and command.